A high school chemistry teacher, Mr. Okafor, follows a coworker's instructions to click "Share" on a quiz he made in a Claude chat. The button isn't there. He sees "Publish" instead.

His quiz is a legacy artifact. Legacy Claude artifacts, made in a chat, show "Publish" or "Share & copy link" in place of "Share," and they are shared through those options under their own rules. The "Share" menu steps his coworker described don't match what he has.

A second kind of artifact also sits outside the standard sharing steps. Live artifacts, which are Claude Cowork artifacts made before August 19, 2026, have their own sharing rules. If Mr. Okafor wants to share a Cowork artifact from before that date, the Help Center guidance on using live artifacts in Claude Cowork applies.